Filling the prompt cache without having Claude write a reply is possible from a request inside a Message Batch. The request sets its output limit to zero, so the cache is populated and no response is generated. Zero is also the lowest number the field allows. In the `params` object of the Claude API's beta `POST /v1/messages/batches` call, this is written as `"max_tokens": 0`.